# Worked example: a codebase research skill that runs in Explore

A developer who often asks Claude Code to investigate how part of a repository works can package the request as a skill, which is a `SKILL.md` file of instructions. The version below, named `deep-research`, runs in a subagent so that the work happens in isolation from the main conversation:

```yaml
---
name: deep-research
description: Research a topic thoroughly
context: fork
agent: Explore
---

Research $ARGUMENTS thoroughly:

1. Find relevant files using Glob and Grep
2. Read and analyze the code
3. Summarize findings with specific file references
```

The file and the agent split the job. Everything below the frontmatter becomes the task, while the built-in Explore agent contributes tools optimized for exploring a codebase.

An invocation passes through four stages:

1. Because of `context: fork`, Claude Code sets up a new, isolated context.
2. The subagent is handed the skill content, here the "Research $ARGUMENTS thoroughly" instructions, as its prompt.
3. The `agent` field settles the execution environment, meaning the model, the tools and the permissions.
4. On finishing, the subagent summarizes what it found and returns that summary to the main conversation.

The subagent can't see the conversation history, so the three numbered steps must make sense without it.

Explore is only one possible value. The `agent` field accepts the built-in agents `Explore`, `Plan` and `general-purpose`, or any custom subagent defined in `.claude/agents/`. Deleting the `agent: Explore` line would still leave a forked skill, but Claude Code would then run it with `general-purpose`.